A QA tester on a recipe-costing product opens several of the product's screens beside a Claude chat, where they appear as tabs. He closes them one by one with each tab's own control and never closes the panel itself. When he asks Claude for another costing sheet, it stays among the messages.

The screens are views, meaning rendered instances of an MCP App's UI. The server sets `preferredDisplayMode` to `fullscreen` to have Claude open them in the side panel without a click. Where the side panel shows views as tabs, closing the last tab of a connector's views counts as the user closing that connector's view. Views from the connector then stay in that conversation despite `preferredDisplayMode`.

To reset his test, he opens one of the connector's views with the expand button above an inline view, or he reloads the page.